**Q: Next quarter we may move from one service account to a credential per customer. Can we fetch each customer's Linked billing tokens when we get there?**

No, the time to capture them is at linking. The code exchange in Linked billing (beta, part of Claude Platform OAuth) returns the customer's OAuth tokens only once. Requests sent as your operator service account don't need them, but using a separate credential for each customer does, so store them as secrets now. The `access_token` works for up to 1 hour. The `refresh_token`, which gets new access tokens, is returned only if you asked for `offline_access`. If you asked for one and lost it, you can't get it again unless you unlink the customer and they link again.